**Checks that belong to one agent only**

Dmitri built a Claude Code agent for database work. He wants a safety script to run before that agent's tool calls, but not during everything else he does. His current script runs everywhere and tries to guess when it should stay quiet.

The answer is to define hooks, steps that Claude Code runs on certain events, in the agent's frontmatter, the settings block at the top of its file. Claude Code 2.1.0 (January 7, 2026) let agents define PreToolUse, PostToolUse and Stop hooks scoped to the agent's lifecycle. Dmitri moves his script into a PreToolUse hook there.

The same version extended hooks in three other ways. It added hooks support for skill and slash command frontmatter, added the `once: true` config for hooks, and let plugins use prompt and agent hook types, where previously only command hooks were supported.